Context editing is the Claude API feature that clears old tool results or old thinking blocks by rule. It differs from compaction, the beta feature that has Claude write a summary on the server to replace older turns. Context editing removes the old content without summarizing it, so it is the choice when rule-based clearing is the goal.